**`your_revert_condition` and `yourRevertCondition`**

`your_revert_condition` (Python) and `yourRevertCondition` (TypeScript) are placeholders in the Claude Agent SDK's "checkpoint before risky operations" example, which rewinds files to the latest checkpoint during the stream. Neither name is defined, so replace it before running the code. Your substitute is the check that decides when to revert, such as error detection, a validation failure or user input. Here `safe_checkpoint` holds the most recent checkpoint UUID and `client` is the `ClaudeSDKClient`:

```python
if your_revert_condition and safe_checkpoint:
    await client.rewind_files(safe_checkpoint)
    break
```